The Output tokens lever in `/claude-api latency-optimize` is the entry that covers prompt wording as a way to reduce latency on the Claude API. A lever here is something that can be changed to shorten the wait. Wording is a limited one: some parts of the wait respond to it and others do not. When a developer has fixed the model and effort and wants to work on phrasing, the workflow's first answer says, for that developer's code, where wording can help and where it can't.